**Q: Experienced backend dev, new to Claude. I'd normally isolate tenants with a `tenant_id` column. What's the equivalent for uploaded files?**

With the Claude Files API, the isolation boundary is the workspace, so create a separate workspace for each tenant. That gives every tenant's data hard isolation from all other tenants. In a shared workspace, any API key with access can reach every file.

Plan around the count: an organization can have up to 1,000 workspaces by default, and your account team handles requests for more.

Your platform matters too. On Claude Platform on AWS and on Claude Models on Google Cloud (Anthropic managed), the cloud provider's IAM (identity and access management) controls access to workspaces. Review the guidance on access on cloud platforms before relying on workspaces for tenant separation there.